Enterprise Frontier Safeguards (EFS), Anthropic's misuse detection offering for business customers, was announced in September and later opened in public beta. Between those two steps, Anthropic developed it further with over 100 customers. That group included a quarter of the Fortune 100, along with many companies in industries that have strict rules on data visibility, such as healthcare, financial services and law. Bridgewater, Salesforce and Stripe were among the enterprises that evaluated EFS during its private beta.